Failed items on a personal benchmark point to the places where a future model could change how you work. To turn them into options, ask Claude to run the benchmark, review the items it fails, and propose three rules, each pairing a reliably passed item with a change to make and a check to keep. Learners make this request in their course chat during AI Fluency for Scientists, the beta Claude Academy course.